**Review comments on a resume function for Claude Managed Agents (Go SDK, beta)**

A teammate submitted this code to rejoin a session after a dropped connection:

```go
seenEventIDs := map[string]struct{}{}
history := client.Beta.Sessions.Events.ListAutoPaging(ctx, session.ID, anthropic.BetaSessionEventListParams{})
for history.Next() {
    seenEventIDs[history.Current().ID] = struct{}{}
}

stream := client.Beta.Sessions.Events.StreamEvents(ctx, session.ID, anthropic.BetaSessionEventStreamParams{})
tail:
for stream.Next() {
    event := stream.Current()
    if _, seen := seenEventIDs[event.ID]; seen {
        continue
    }
    seenEventIDs[event.ID] = struct{}{}
    switch event.AsAny().(type) {
    case anthropic.BetaManagedAgentsSessionStatusIdleEvent:
        break tail
    }
}
```

**Order of calls.** Move `StreamEvents` to the top and add `defer stream.Close()` directly under it. The stream should be open and buffering during the time that the history is being listed.

**Unchecked iterators.** The `map[string]struct{}` set of IDs is right, but `history.Err()` has to be tested after the listing loop. The tail loop needs the matching `stream.Err()` check.

**Idle is not always the end.** A stop reason of `requires_action` means the session is waiting on the client. Break only for other reasons, and answer each paused call at that call's own event:

```go
switch event := event.AsAny().(type) {
case anthropic.BetaManagedAgentsSessionStatusIdleEvent:
    if event.StopReason.Type != "requires_action" {
        break tail
    }
}
```

**Unanswered tool calls.** Nothing here confirms a paused call. A call whose evaluated permission is `ask` needs an `OfUserToolConfirmation` event, with `ToolUseID` set to the call event's ID and an allow or deny `Result`, sent through `client.Beta.Sessions.Events.Send`. That covers live calls and also any `ask` in the history that has no confirmation and no result. As written, the history loop records such a call's ID and never answers it.